Depreciation & Amortization (D&A) is the last item in Step 3, Model Operating Expenses, of the Task 2 financial modeling workflow in the initiating-coverage skill, part of Anthropic's financial-services repository. The workflow gives Claude three instructions for it: link D&A to the CapEx (capital expenditures) schedule, apply the depreciation rates from the Assumptions, and calculate annual D&A. These are given as a short list rather than as a row-by-row template.